**Q: A colleague told me `/vendor-review` in Anthropic's Operations plugin handles renewals and head-to-head comparisons too, and isn't limited to brand-new vendors. Is she right?**

She is. The `/vendor-review` skill, part of the Operations plugin in the anthropics/knowledge-work-plugins repository on GitHub, names four situations it is meant for. The first is reviewing a proposal from a new vendor. The second is deciding whether to renew or replace a contract. The third is comparing two vendors side-by-side. The fourth is building a total cost of ownership (TCO) breakdown and a set of negotiation points before procurement sign-off. A team whose existing contract is coming up for renewal is therefore as much an intended user as one looking at its first proposal from a supplier.